An employment policy may need state supplements wherever the law differs, and Claude for Legal drafts the policy with those supplements through `/employment-legal:policy-drafting`, the Policy Drafter agent. An internal investigation matter needs to be opened, tracked, added to and summarized, which is handled by `/employment-legal:investigation-open`, the Investigation Lead agent. Anthropic's `employment-legal` plugin contains both. The attorney using the plugin is responsible for the legal positions taken in the resulting work product.